**Model switching without a fallback model chain**

A fallback model chain (backup models set with `--fallback-model` or `fallbackModel`) isn't required for Claude Code to change models when a model isn't available to the account. Claude Code can switch with no chain configured when the Anthropic API, Amazon Bedrock, Google Cloud's Agent Platform, or Microsoft Foundry refuses the model. On v2.1.354 or later, it can also switch when Claude Platform on AWS or Claude Models on Google Cloud (Anthropic managed) refuses the model.